One constant named `RETENTION_YEARS` governs a sync job at a boat-charter marketplace. It mirrors both Claude activity events and chat text from the Compliance API, and the developer assumed that both stay available equally long.

Two separate clocks apply. The Activity Feed, which logs who did what and when, retains 6 years of organization activity, and a new event becomes queryable within 1 minute of occurring. Chat, file, and project content follows whatever retention rules the organization has configured, indefinite by default, unless a user deletes it sooner.

Because the rules are independent, an event can outlast the chat it describes under a shorter content policy or after a user deletion. Under the default, content can outlive its 6-year-old events. The job needs one setting for the feed and another for content.